An individual user cannot sign in to Claude inside Slack until a workspace administrator has approved the Claude app for the organization. After that step, each person authenticates with the Claude account they already have. The team also needs a paid Slack plan, and the app is obtained from the Slack Marketplace. Anthropic set these conditions on October 1, 2025, the day it made Claude in Slack available.